**Q: What's the Linux command for Claude Code desktop alerts, and will it work when I'm SSH'd into a server?**

In the `Notification` hook in `~/.claude/settings.json`, which fires when Claude is waiting for input or permission, set the command to:

```bash
notify-send 'Claude Code' 'Claude Code needs your attention'
```

Don't expect it to work over SSH. `notify-send` needs a desktop notification daemon, which headless servers, SSH sessions, and most containers don't have. When nothing shows up, test the command directly first:

```bash
notify-send 'Claude Code' 'test'
```

If the command isn't found, install the `libnotify-bin` package on Debian and Ubuntu, or your distribution's equivalent.